A path-scoped rule in Claude Code is a rule whose frontmatter includes a `paths:` field listing file patterns. It loads only when Claude reads files that match. Anthropic's example looks like this:

```
---
paths:
  - "src/api/**"
  - "**/*.handler.ts"
---
All API handlers must validate input with Zod before processing.
```

A rule scoped to `src/api/**` stays out of context during a docs-only session.